`ToolError` is the exception that a URL policy raises to refuse a `navigate` URL in Claude's browser toolset, in beta in the Python and TypeScript SDKs. Python imports it from `anthropic.tools`, and TypeScript from `@anthropic-ai/sdk/helpers/beta/toolsets`. Below, `is_allowed` is your own check, `MyBrowser` is your driver class, and `backend` is your browser wrapper. Even with a policy in place, a clicked link or a redirect can take the browser to loopback, link-local, or private addresses.

```python
def url_policy(context: BetaURLContext, url: str) -> None:
    if not is_allowed(url):
        raise ToolError(f"blocked: {url} is not on an allowed host")

browser = MyBrowser(backend, url_policy=url_policy)
```